**Admin-only or admin and master: comparing Zoom Rooms scopes**

The partner-built Zoom plugin in Anthropic's knowledge-work-plugins repository lists granular OAuth scopes for Zoom API endpoints in its `granular-scopes.md` reference. Each Zoom Rooms scope there ends in a level, `:admin` or `:master`. Many endpoints appear at both levels, and some appear at `:admin` alone.

*Listed at both levels*

| Endpoint | Scope, with `:admin` or `:master` appended |
|---|---|
| Get Zoom Room account profile | `zoom_rooms:read:account_profile` |
| Update Zoom Room account profile | `zoom_rooms:update:account_profile` |
| Use Zoom Room controls | `zoom_rooms:update:room_control` |
| Update E911 digital signage | `zoom_rooms:update:room_controls` |

The last two rows differ by one letter. Room controls use the singular `room_control`, and E911 digital signage uses the plural `room_controls`.

*Listed at `:admin` only*

| Endpoint | Scope |
|---|---|
| Get Zoom Room sensor data | `zoom_rooms:read:sensor_data:admin` |
| Get Zoom Rooms virtual controller URL | `zoom_rooms:read:virtual_controller:admin` |
| List calendar services | `zoom_rooms:read:list_calendar_services:admin` |
| Start calendar service sync process | `zoom_rooms:update:calendar_service:admin` |
| Delete a calendar service | `zoom_rooms:delete:calendar_service:admin` |

Sensor data and the virtual controller URL sit in the main Zoom Rooms group, where most other endpoints have a `:master` form, yet the plugin's reference gives these two no such variant. The calendar rows follow a rule for their whole group: every Zoom Rooms Calendar endpoint in the reference carries an `:admin` scope and nothing else. The account profile endpoints, by contrast, come from the Zoom Rooms Account group and are listed at both levels for getting and for updating the profile.